# From booking form to strict tool: a UI developer's walkthrough

A flight search screen has three fields: a destination, a departure date and a passenger dropdown that runs from 1 to 10. The first two are mandatory. To let `claude-opus-5-6` fill them through the Claude API, describe the form as a tool and turn on strict tool use, which suits cases where parameters must exactly match a schema. This Python definition goes in the `tools` list of `client.messages.create`:

```python
{
    "name": "search_flights",
    "strict": True,
    "input_schema": {
        "type": "object",
        "properties": {
            "destination": {"type": "string"},
            "departure_date": {"type": "string", "format": "date"},
            "passengers": {
                "type": "integer",
                "enum": [1, 2, 3, 4, 5, 6, 7, 8, 9, 10],
            },
        },
        "required": ["destination", "departure_date"],
        "additionalProperties": False,
    },
}
```

The text box maps to a string, the date picker to a string with `"format": "date"`, and the dropdown to an integer `enum`. The mandatory fields go in `required`.

With streaming, two events are tempting to wire to the interface, and each means less than it seems.

The start of the `tool_use` block, the content block that carries the call, happens when the call's first input is ready. It doesn't mean that all fields are known. It may also leave nothing to animate, since the input can arrive all at once when the call ends.

The `content_block_stop` event closes the block, yet it isn't a signal to start the search. If the stream then ends with an `error` event or a stop reason other than `tool_use`, even that closed call must not be executed. Trigger the search only after `message_stop` arrives with the stop reason `tool_use`.